Priya runs engineering for an online garden-supply shop. Their chat assistant already answers shoppers, but replies are slow and the bill keeps climbing. She wants it checked against a known design, and she has no wish to start over.

The commerce-builder plugin for Claude Code, from the GitHub repository anthropics/commerce-agents, has a command for this case: `/review-commerce-agent`. It maps a shopping or merchant agent that the user already runs or is building, compares it row by row with the `anthropics/commerce-agents` reference, and converts only the rows the user picks. It is meant for an existing commerce agent, assistant or chatbot whose latency, cost, UI or safety needs bringing in line, not for starting a new one.

Priya installs the plugin first:

```bash
claude plugin marketplace add anthropics/commerce-agents
claude plugin install commerce-builder@claude-commerce-agents
```

She then types `/review-commerce-agent`.